**Can `httpx2.alias_httpx()` go inside my `main()` function, after the normal import block? My style checker wants imports first.**

That placement is too late if anything in the import block has loaded `httpx` or `httpcore`. The function, which applications on the `anthropic` Python SDK 1.x use to make those two names resolve to `httpx2` and `httpcore2`, raises `RuntimeError` when either module has already been imported. It belongs at the very top of the application's entry point, ahead of your other imports:

```python
import httpx2

httpx2.alias_httpx()

import httpx
```

Repeating the call is harmless. If the alias is already in place and some other code path calls `httpx2.alias_httpx()` again, the second call is a no-op.